**Requests that bring in the Carbone templating reference**

A request to Claude for a PPTX template that loops over slides with dynamic images concerns Carbone templates or document generation, Carbone being a declarative templating language. So does asking for date and currency formatters, for conditional formatting in an XLSX template, or for a DOCX invoice template with line item loops and a total. Questions on these subjects automatically trigger the Carbone Skill, a plugin from the Claude marketplace whose listing offers all four as example prompts.